Editors at a local newsroom want to know what the automated checker said about each election fact sheet an agent drafts. The desk's developer also wants token counts for every round of checking.

Both come from one event in Claude Managed Agents (beta, header `managed-agents-2026-04-01`). In an outcome, a grader scores the draft against a rubric, and `span.outcome_evaluation_end` closes each evaluation cycle:

```json
{
  "type": "span.outcome_evaluation_end",
  "id": "sevt_01jkl...",
  "outcome_evaluation_start_id": "sevt_01def...",
  "outcome_id": "outc_01a...",
  "result": "satisfied",
  "explanation": "All 12 criteria met...",
  "iteration": 0,
  "usage": {
    "input_tokens": 2400,
    "output_tokens": 350,
    "cache_creation_input_tokens": 0,
    "cache_read_input_tokens": 1800
  },
  "processed_at": "2026-03-25T14:03:00Z"
}
```

Editors read `explanation`, and the developer records the four `usage` counts. The event has two triggers: the grader finishing one iteration, or the session being interrupted while an outcome is active. Its arrival alone therefore does not prove that grading took place, so read `result` first.